An unhappy reviewer needs to see that the complaint was read, so a reply should begin with the exact failure instead of "we're sorry for your experience." A change the business made comes next, provided it is real; when nothing changed, that part is left out and no policy is invented. A name and phone number then take the matter offline, replacing "please contact us." The reply ends there, without explaining policy or mentioning a busy season. These four ordered steps are the negative-review pattern in review-reputation, a skill in Anthropic's Small Business plugin.